Dmitri inherited a deployment agent with dozens of configuration files. He has heard that the tool for halting background work was renamed, and he is bracing for an afternoon of search-and-replace across permission settings and hooks.

The rewrite isn't required. The tool is now named `TaskStop`, and its previous names, `KillShell` and `KillBash`, can still be used in permission rules and in hook matchers. They also remain valid in three Python Agent SDK options: `tools`, `allowed_tools`, and `disallowed_tools`. An existing line like the first one below keeps working:

```python
from claude_agent_sdk import ClaudeAgentOptions

old_style = ClaudeAgentOptions(disallowed_tools=["KillShell"])
new_style = ClaudeAgentOptions(disallowed_tools=["TaskStop"])
```

Dmitri can leave the inherited files alone and write `TaskStop` in new configuration. Other old names are a different case: `TaskOutput` and its alias `BashOutput` were removed in Claude Code v2.1.277, and deny entries naming them are silently ignored.